A body of 1,500-2,000 words, phrased as imperative instructions, is the target for the main file of a Claude Code plugin skill. Above that body sits frontmatter whose description is in the third person and includes trigger phrases such as "create X" or "configure Y". Supporting files are named in the text so that Claude knows they exist, and `references/`, `examples/` and `scripts/` are filled in afterward as needed. These requirements for SKILL.md come from steps 4 and 5 of the skill-development skill's workflow in the plugin-dev plugin.